Up to 2 weeks of scientists' time spent transforming complex data can be saved by one Benchling tool, Anthropic's case study on the company reported. The savings come from converting the unstructured contents of study reports or instrument files into records that are structured and searchable, which cuts hours from each study and lowers transcription errors. The tool is Data Entry Assistant, which Benchling built on Claude.